A newly added Claude for Government organization is listed immediately, but people can't use it until something directs them into it. The tenant administrator needs the right people to be placed there at sign-in or provisioning, and may also want to bring over people who currently sit in a different organization. Both are done with a routing rule, which is added on the Identity and access page.